Dr. Okafor once ran a low-risk device study with only IRB approval, and he hopes a low-risk drug study can start the same way. Anthropic's clinical-trial-protocol skill (GitHub repository anthropics/healthcare) says it cannot, and marks this as the key difference from devices.

For devices, the skill notes that a non-significant-risk (NSR) study needs IRB approval only, while a significant-risk study also needs FDA IDE approval. Drugs and biologics have no equivalent of that NSR exemption: the skill states that an IND (Investigational New Drug application) is required for all investigational drugs and biologics, on every pathway. The IND must be submitted before Phase 1 clinical trials begin, and a 30-day FDA review period comes before study start. His schedule therefore needs those 30 days. The skill's output is preliminary and not an official FDA determination.